**My Claude apps gateway logs `upstream <name>: Google issued an access token that expires in <N>s`, yet requests are going through without trouble. It's only a warning, so I can ignore it, right?**

Ignoring it is risky. The warning appears on an upstream whose Google credentials file has type `external_account`. Requests keep succeeding for as long as that access token is valid. Once it expires they fail, unless the token that the file's `credential_source` points to has already been renewed.

If some process writes that `credential_source` token to a file, change its schedule so that the replacement is written more than five minutes ahead of the old token's expiry.